A school district manages its teachers' Macs with a device management (MDM) product other than Intune. The Macs are enrolled, registered in Microsoft Entra ID, and have Intune Company Portal and the Extensible SSO profile. The district's existing Conditional Access policy admits only compliant devices, and the endpoint manager wonders how a Mac that Intune does not manage can qualify when signing in to Claude Desktop on 3P.

With sign-in through the OS identity broker, the operating system's Microsoft sign-in component, such a policy adds a requirement on macOS: the device must also be marked compliant in Intune as the policy requires. An MDM other than Intune meets this through the partner device-compliance integration, which reports compliance to Intune and Entra. The endpoint manager keeps the current MDM and sets up that integration for the teachers' Macs.